The built-in sandbox proxy is the Claude Code component that enforces the network allowlist for sandboxed commands, including those run through the Python Agent SDK. It decides based on the hostname that a request asks for. In its default setup it neither terminates nor inspects TLS traffic, which means techniques such as domain fronting can potentially slip past the allowlist. Configuring a TLS-terminating proxy is possible, and the secure deployment guidance covers how to do it.